**Two skills joined into one quality chain**

Getting from a bad part to a proven fix takes two skills run in order in Anthropic's Claude for Manufacturing plugin. The first, `ncr-writeup`, handles the nonconformance write-up and the history search, which are steps 2 and 3. The second, `root-cause-capa`, takes steps 4 to 7 and finishes on the customer-facing pack. The plugin numbers this pairing Chain 2, and the skill that runs it is `inspection-to-capa`.